**What is Cardboard? I saw it in the Claude marketplace.**

Cardboard is an AI video editor, listed as a plugin in the Claude marketplace. Its job is to take raw footage and turn it into a finished video. The kinds of output its listing names include social clips, highlight reels, product demos, vlogs and event recaps. The listing's tagline sums up the workflow: "Edit videos in minutes: upload clips, cut, add titles, preview and export in chat." You add it to Claude from its marketplace page and then do the editing inside a conversation.